A screenwriting collaboration tool wants an up-to-date ID token for a writer who logged in with Claude earlier. The team's workaround is a banner asking the writer to click the login button again, which interrupts drafting.

A refresh in Sign in with Claude (beta) removes that interruption: it gives the app a new ID token without sending the user back to Claude. It requires a refresh token, which the app obtains by turning on **Offline access** on its **Permissions** tab, adding `offline_access` to `scope` when the sign-in starts, and keeping the `refresh_token` from the code-exchange response.

The team should not treat the token as permanent. It belongs to a sign-in connection, and either the tool's developer or the writer can end that connection. Behavior can also change while the service is in beta.